**The building blocks of Claude for Financial Services**

Anthropic's GitHub repository anthropics/financial-services, titled Claude for Financial Services, is assembled from five kinds of component. All of them are plain files in markdown and JSON, and the repository has no build step.

An *agent* is a self-contained plugin that owns one workflow from start to finish. It consists of a system prompt and the skills that the workflow uses, and it lives in `plugins/agent-plugins/<slug>/`. Claude Cowork and the Managed Agent wrapper both reference that one directory.

A *skill* holds domain expertise, conventions and step-by-step methods, and Claude draws on it automatically when it is relevant. Skills are written once, in `plugins/vertical-plugins/<vertical>/skills/`. Each agent then carries a synced copy of the skills it needs in `plugins/agent-plugins/<slug>/skills/`.

A *command* differs from a skill in how it starts: the user triggers it explicitly as a slash action, such as `/comps`, `/earnings` or `/ic-memo`. Commands are stored in `plugins/vertical-plugins/<vertical>/commands/`.

A *connector* is an MCP (Model Context Protocol) server that wires Claude to a firm's data, including terminals, research platforms and document stores. Every connector is centralized in the core financial-analysis plugin, in `plugins/vertical-plugins/financial-analysis/.mcp.json`, and the other plugins share them. A provider may require a subscription or API key for MCP access.

A *managed-agent wrapper* prepares an agent for headless deployment. It combines an `agent.yaml` file, depth-1 subagents and steering examples, and it is kept in `managed-agent-cookbooks/<slug>/`.

| Component | Location |
|---|---|
| Agent | `plugins/agent-plugins/<slug>/` |
| Skill, as authored | `plugins/vertical-plugins/<vertical>/skills/` |
| Skill, bundled copy | `plugins/agent-plugins/<slug>/skills/` |
| Command | `plugins/vertical-plugins/<vertical>/commands/` |
| Connector | `plugins/vertical-plugins/financial-analysis/.mcp.json` |
| Managed-agent wrapper | `managed-agent-cookbooks/<slug>/` |